`CMA_iterate_fix_failing_tests.py` is a Claude Managed Agents notebook in Anthropic's claude-cookbooks repository. Its focus is a do → observe → fix loop on a failing test suite, and it runs in about 2 minutes. The notebook reads the `iterate/` fixture in `managed_agents/example_data/`, a tiny `calc.py` package with three planted bugs and the matching test file. One failure is downstream of another, so a careful agent fixes the root cause and watches the second test pass on its own.